**BlackLine Systems: what the platform is and what it runs on**

BlackLine Systems appears on the Claude Marketplace as an agentic finance and accounting platform powered by Claude. Its tagline there reads, "Audit-ready AI for every finance and accounting process, from close to cash."

BlackLine calls itself the Agentic Financial Operations Platform for the Office of the CFO, the group headed by a company's chief financial officer. It names three things that it helps finance and accounting teams do: connect data, automate complex processes, and orchestrate work across the financial ecosystem.

The platform is powered by Verity AI and Claude. According to the Claude Marketplace listing, BlackLine combines three ingredients: advanced AI capabilities, deep expertise in financial processes, and built-in controls. The stated purpose of that combination is greater efficiency, accuracy and confidence across financial operations.

Control also appears as a capability of its own, under the label "Govern AI with confidence." There the listing says that teams keep visibility, oversight and control over activities that AI carries out. It attributes this to two mechanisms. One is governance that is built into the platform. The other is human-in-the-loop processes, meaning processes in which people take part alongside the AI. Both are described as supporting trust and accountability.

All of these benefits are claims made for BlackLine in its Claude Marketplace listing.